**We marked a customer for Enterprise Frontier Safeguards, they went to `pending`, then got declined, and our webhook stayed silent the whole time. What else does it miss?**

Both of those changes are silent when the profile had no Enterprise Frontier Safeguards (EFS) approval. No `user_profile.program_status_updated` event reaches you for these changes:

- a move to `pending` because your platform marked the customer
- a decline of a user profile without EFS approval
- a change made before the webhook endpoint is registered, or while it's disabled
- a change whose last delivery retry fails
- the deletion of a user profile

Catching them takes a scheduled check running alongside the webhook. The status it needs is in `programs.efs`, returned by `GET /v1/user_profiles/{id}`.